**A 30-50 page report sounds like it would use up a lot of tokens. I assume the initiating-coverage skill has Claude trim things down once the budget gets tight?**

It asks for the opposite. The Task 5 (Report Assembly) workflow of that skill, found in the equity-research plugin of Anthropic's financial-services repository, instructs Claude to use whatever tokens are needed to deliver a complete, professional report. Its final reminder addresses a shrinking budget directly: "If running low on tokens, that's expected and acceptable for this task. Keep going." The allowance is stated for this task, the assembly of the final report. Skipping sections to conserve tokens also appears on the workflow's list of things Claude should never do.